**Can an agent get paused again after I resume it?**

*We run self-hosted Claude Managed Agents with risk detection. I assumed that manually resuming a flagged agent overrides any further pausing. A teammate says it could be stopped again without either of us touching it. Who's right?*

Your teammate is, provided that automatic pause is turned on for risk detection. With that setting on, the next check can pause the agent again even though you resumed it.

Do the repair before resuming. The sequence is to pause, apply the fix, update the existing sessions, and only then click **Resume** and confirm with **Resume agent**. Keep in mind what a pause does: it stops running sessions, blocks new sessions, and ends the sandboxes of all of the agent's sessions.